Aisha is moving a desktop-automation script to a new tool declaration and pastes over her previous settings for the display number and for magnification. She asks in review whether they belong there.

They don't. In the Claude Messages API, a computer toolset entry, which declares the computer tool family as one item in `tools`, carries only three fields: `type`, `configs` and `cache_control`. The options `display_number` and `enable_zoom` are single-tool options and are not fields of a toolset entry, and the entry has no `name` either. The cleaned-up version is:

```json
{"type": "computer_toolset_20260801"}
```

Zoom needs no replacement setting if she wants it available, because every member of the toolset is enabled by default. To control it explicitly, she uses `configs.zoom.enabled`.